**My guess is that `preflight.py` in Anthropic's computer-use-best-practices quickstart is about macOS permissions. Have I got that right?**

Yes. In the computer-use-best-practices project of the anthropics/claude-quickstarts repository, `computer_use/preflight.py` checks two macOS permissions: Screen Recording and Accessibility. The project supports macOS only, and its key handling, `pyautogui` backend and `sandbox-exec` use are all Mac-specific.

The permission check is not a safeguard. The agent has full control of your mouse, keyboard and screen, and Anthropic warns that nothing stops it from uploading screenshots with sensitive information to the API, deleting or overwriting important data, or operating any application. Running it outside a virtual machine is strongly discouraged, and Anthropic's advice is to use a disposable macOS VM.